The Adspirer Advertising Agent plugin, listed in the Claude marketplace, supports eight advertising platforms. From Claude, a user can run Google Ads, Meta (Facebook and Instagram) Ads, TikTok Ads, LinkedIn Ads, Microsoft Advertising (Bing), Amazon Ads, Walmart Connect and ChatGPT Ads. All of these are reached through Adspirer's hosted MCP (Model Context Protocol) server.